`StructuredOutputModel` and `StructuredOutputModelTrait` are the two pieces that a structured output schema class carries in the Anthropic PHP SDK. Such a class describes the JSON shape of Claude's response through its typed properties. It implements `Anthropic\Lib\Contracts\StructuredOutputModel` and uses the trait `Anthropic\Lib\Concerns\StructuredOutputModelTrait` inside its body. The two names live in different namespaces, `Contracts` and `Concerns`.

```php
use Anthropic\Lib\Concerns\StructuredOutputModelTrait;
use Anthropic\Lib\Contracts\StructuredOutputModel;

class Address implements StructuredOutputModel { use StructuredOutputModelTrait; public string $street; }
```